CC BY-SA 4.0 is the license that covers data from three providers, GTDB, SPIRE and Biohub's ESM Atlas, in a protein database that Claude can query. The DOE Joint Genome Institute supplies some further data. Results carry a license or credit, though only when their origin is known. The database in question is reached through mgdb, the metagenomic database plugin in the Claude marketplace.